**When I'm speaking with Claude, can it actually check my calendar or look something up online, or is it cut off from all that?**

It isn't cut off. During a conversation in voice mode, Claude's spoken-conversation feature, Claude can run web searches and use the tools you've connected, like Gmail, Google Calendar, Google Docs, and Slack. You could ask it aloud to check your calendar before a meeting or catch you up on email. Connected tools behave as they do in text chat and follow your plan's rules: the Free plan allows one connected tool, and paid plans allow more. Be aware that some results can't be shown on screen in voice mode, and using several tools at once can add a short delay.